Buying prepaid credits is not an option for teams that pay for Claude through CCU (Claude Consumption Unit) billing on AWS Marketplace or the Azure Marketplace. They pay after the usage occurs: Anthropic reports the CCU quantity every hour, and an invoice follows each month. This arrears-only, postpaid arrangement is the payment model of Claude in Microsoft Foundry on Azure and of Claude Platform on AWS.